**Q: As an admin, can I stop HTML previews in SSH and WSL sessions of Claude Desktop's Code tab from running scripts, without taking web browsing away from users?**

Yes. Set the `disableRemotePreviewScripts` managed setting to `true`:

```json
{
  "disableRemotePreviewScripts": true
}
```

HTML previews in SSH and WSL sessions then don't run scripts in the Browser pane or the **Files** pane, and users can still browse external sites. The Browser pane requires Claude Desktop v5.1231.0 or later, and the file pane requires v7.37095.0 or later.

The setting doesn't cover exported files. If a user exports a file and opens it in a browser, its scripts run there, with or without this setting.